Kwame operates the telemetry dashboards for his company's third-party (3P) deployment of Claude Desktop. When someone reports a problem, he cannot tell which events in the OpenTelemetry collector belong to that person, so he matches timestamps by hand.

Claude Desktop v1.24012.0 (2026-07-21) added `enduserAttribution` for 3P deployments. It shows the signed-in user's identity in the sidebar, account menu and Code tab, and includes it as the OpenTelemetry `enduser.id` attribute on telemetry sent to the configured collector. Kwame can look up the reporter's events by that attribute. Administrators can turn the feature off, and an existing static `enduser.id` is kept.

The spelling depends on the version. v1.25927.0 (2026-08-04) corrected the key to `endUserAttribution`, with a capital U. The earlier `enduserAttribution` is still accepted but records a configuration warning, so Kwame should write the corrected form on that version or later.